# Design note: time and ownership for Bash commands in Claude Code

Two separate clocks and one ownership rule bear on how long a Bash command lives in Claude Code.

## The Bash timeout

The first clock is the command's timeout, which you change with the Bash timeout environment variables. Reaching it does not have to end the work: Claude Code can move an unfinished command to the background, where it runs asynchronously. That path depends on background commands being available. If they are off, the command stops at its timeout.

There are two ways to end up with them off. One is an environment variable:

```bash
export CLAUDE_CODE_DISABLE_BACKGROUND_TASKS=1
```

The other is starting Claude Code in bare mode, which has the same effect. Either way, more than background commands goes away. The `Ctrl+B` shortcut, which moves a running Bash invocation to the background, is lost, along with other background features such as running skills in the background.

## The background time limit

The second clock applies once a command is in the background, and it depends on the kind of session.

| Session | Background time limit |
| :- | :- |
| Local session you work in from a terminal, the desktop app or the VS Code extension | None |
| Unattended session, such as a `-p` run or a cloud session | The command is stopped at its time limit |

## Commands started by a subagent

When a foreground subagent starts a background command, the command lasts no longer than that subagent's run. It ends when the run ends, in all three outcomes: the run finished, it failed, or it was interrupted.